**Archive and Unarchive for Claude Code cloud sessions**

**Archive** removes a Claude Code cloud session from the session list in the sidebar at claude.ai/code. To use it, hover over the session in the sidebar, open its **⋯** menu, and select **Archive**. Archived sessions are listed at https://claude.ai/code/sessions?surface=archived. On that page, hovering over a session, opening its **⋯** menu, and selecting **Unarchive** puts it back in the sidebar's session list.